Two squads at a fintech startup share one Anthropic organization. A backend developer on the second squad copies a Terraform block from the first to create a machine identity, applies it, and gets a 409 back.

The cause is the name. On the `anthropic_service_account` resource of the Anthropic Terraform provider (public beta), which manages a non-human identity called a service account, `name` must be unique within the organization, and a duplicate name returns 409. The first squad had already taken the name he copied. `name` is a String and the only required argument. It is a slug identifier, limited to lowercase letters, digits and hyphens, so a value such as `Nightly Reports` does not fit the format. He picks an unused slug:

```terraform
resource "anthropic_service_account" "example_service_account" {
  name = "nightly-reports-2"
}
```